**A tool result is sent with role `user`, so it starts a fresh turn, correct?**

No. In the Claude API, a user message that holds tool results continues the current assistant turn. A whole tool loop counts as one turn no matter how many requests it takes, and the turn finishes only when Claude gives its full response. This exchange is a single turn made of two requests:

```text
User:      What's the weather in Paris?
Assistant: [thinking] [tool_use: get_weather]
User:      [tool_result: 20°C, sunny]
Assistant: [thinking] [text: It's 20°C and sunny in Paris.]
```

The first request yields the `get_weather` call, the second yields the answer, and the answer closes the turn. Either `thinking` block may be absent. The boundary has a practical effect, since one turn runs with one thinking setting.